Pulumi is a plugin listed in the Claude plugin marketplace for building cloud infrastructure with Pulumi. It provides skills in four areas: writing infrastructure as code, troubleshooting deployments, managing secrets, and migrating from other tools. The migration sources that its listing names are Terraform, CloudFormation, AWS CDK and Azure ARM (Azure Resource Manager). The listing appears at claude.com/marketplace/plugins/pulumi.